Production Twilio applications are hard to build, according to Michael Carpenter, Director of Product on Twilio's Programmable Voice team, because the surface area is enormous (dozens of products, thousands of parameters) and the failure modes are often silent. He gave three examples. A misconfigured webhook throws no error and simply doesn't fire. A call that fails to connect can show completed status, because the parent call completed even though the child call never answered. A recording callback with a relative URL generates an error that Twilio logs in the debugger, where, he said, no one looks.